Picture a long debugging session in which one fix failed, a second approach was dropped for a reason, and the user ruled out changing a certain interface. After summarization, the model still needs all three facts: the problem and its handling, the abandoned option with its reason, and the user's boundary in exact terms. These categories are the first half of the six-item list in the recommended prompt for compacting Claude Fable 5.1 conversations on the client side. The third category also spans requests, decisions, agreements, preferences, and constraints.